Two recruiters, Anneke and Tom, discover that they have each set up nearly the same automation for sorting applications, and neither knew about the other's work. A colleague in the sales office now wants something similar. They ask whether there is a way to work on one version together and let others use it.

Gumloop's listing on the Claude Marketplace describes this way of working. In Gumloop, an AI agent platform, teams share three things across the company: agents, skills and knowledge. The listing says teams can build, test and publish agents collaboratively. Anneke and Tom could therefore build a single agent, test it together and publish it. Afterwards they could improve it together using shared knowledge and skills, and the sharing extends beyond their own team to the rest of the company, including the sales office.